**`withType()`, `add()`, and type comparisons in the Claude PHP SDK**

`withType()` takes only the string in the Claude PHP SDK for API version `2026-10-21`, on classes whose required one-value enum was removed (nearly all are beta Managed Agents classes). The same holds for the `type` argument of `$client->beta->sessions->resources->add()`, where it defaults to `'file'` and can be left out. Comparisons move from the enum case to the string:

```php
// Before
$event->type === Type::AGENT_MESSAGE->value;

// After
$event->type === 'agent.message';
```